Before his logistics company builds its internal tools on the Model Context Protocol (MCP), an engineering manager has two worries that pull against each other. A leadership vacancy might drag on for months, or a hasty replacement might be named with no one keeping watch.

SEP-2085, the MCP governance proposal created 2025-12-05 and now Final, speaks to both. It passed over an open election and designed succession to be quick while maintaining checks through the existing maintainer structure. When Lead Maintainers remain, they appoint the successor, by majority vote if there are several, and keep governing until then. When none remain, the Core Maintainers appoint one by majority vote within 30 days, and the project operates by two-thirds vote of Core Maintainers in the meantime.

These rules describe the design as accepted; SEP-2085 does not reflect later changes.